Removing one particular version of a skill in the Claude API is done with a DELETE request addressed to that version. The address has two placeholders to fill in. `{skill_id}` holds the identifier of the skill, and `{version}`, the last segment, says which of its versions to delete.

```
DELETE /v1/skills/{skill_id}/versions/{version}
```

The endpoint that handles this request is called Delete Skill Version.